**Briefing: the formative data follow-up in ELA differentiation**

*What it is.* Anthropic's `k12-lesson-differentiation` skill (GitHub: anthropics/k12-teacher-skills) instructs Claude, in its English language arts reference, to request formative data after it has generated a tiered plan. The base prompt reads:

> "Do you have any reading data — ORF scores, running records, a phonics screener, or writing samples — that could help me target the right scaffolds? Even informal notes on where students got stuck would help."

ORF means oral reading fluency. Claude is told to adjust this prompt by grade band.

*Grades K–5.* The request should name ORF scores, running records or phonics screener results. The reference calls this the highest-stakes formative assessment follow-up in ELA and says it must not be treated as optional. Its reasoning is that a below-level student with a decoding gap needs an entirely different scaffold approach from one with a comprehension gap, and that comprehension scaffolds built for a student with a decoding gap waste instructional time. The default tiered plan is only a best guess, and the reference considers the difference too consequential to leave unconfirmed when data may be available.

*Grades 6–12.* Here Claude should ask for exit ticket results or writing samples that show where inference or argument structure breaks down. According to the reference, data at these grades usually confirms the default assumption and does not usually invert it.

*The assumption being tested in grades 6–12.* Absent data, the skill treats below-level students in grades 6–8 and 9–12 as having gaps in vocabulary and background knowledge. It identifies academic Tier 2 and Tier 3 vocabulary (categories of words, unrelated to the lesson's tiers) as the most common bottleneck. Because decoding is likely sufficient for word recognition, semantics and syntax are scaffolded first.